**Slow MCP server: will my hook wait for it?**

*My server takes a while to come up. If an `mcp_tool` hook fires in Claude Code while it's still connecting, does the hook wait?*

That depends on the event. Where a hook is able to block or change the result, as with `PreToolUse` or `Stop`, Claude Code holds off until the connecting server is ready and then calls the tool. The wait has two limits: it lasts at most `MCP_TIMEOUT`, and it has to fit within the hook's own `timeout` field, the number of seconds before the hook is canceled. On observational events, such as `Notification` or `SessionEnd`, Claude Code doesn't wait for the server at all.